`schema_enforcement_failed` is a stop reason that Claude models later than Claude 5.5 can return in the rare case that a response doesn't match your schema. The Claude SDK tool runner (beta), the helper that automates the tool-use loop, exits its loop at this stop reason unless your code changes the messages during that turn. When the request uses a JSON output format, the runner can raise a parse error instead of exiting this way.